A mid-outcome `user.message` in Claude Managed Agents (beta) is an optional nudge to the direction of work, never a requirement. Once `user.define_outcome` has set a rubric-graded goal, the agent knows to continue until a terminal result, so prompts such as "keep going" shouldn't be sent. When a nudge is useful, two session states can block it. At `budget_reached` it returns a 400. At `requires_action` it also returns a 400, except that sessions with async tools usually accept it.